To tell whether your company has already applied for Enterprise Frontier Safeguards (EFS, a Claude Platform beta), look at the EFS card in the Verification Portal. If an application was submitted and the company should wait for the decision, the card shows **View**. If the company still needs to go through the application, the card shows **Apply**.